**`.addVaultId(vault.id())` on the session builder**

`.addVaultId(vault.id())` is a `SessionCreateParams.builder()` call in the Anthropic Java SDK that links a vault to a new Claude Managed Agents session (beta). A vault holds credentials, and for GitHub integration it holds the GitHub MCP credential. The call goes in the very builder chain that mounts the repository with `.addResource(...)`, so one `create` request covers both.

```java
var session = client.beta().sessions().create(SessionCreateParams.builder()
    .agent(agent.id())
    .environmentId(environment.id())
    .asyncTools(BetaManagedAgentsSessionAsyncToolsEnabledParams.builder().build())
    .addVaultId(vault.id())
    .addResource(BetaManagedAgentsGitHubRepositoryResourceParams.builder()
        .url("https://github.com/org/repo")
        .mountPath("/workspace/repo")
        .authorizationToken("ghp_your_github_token")
        .build())
    .build());
```